**Memory, text editor, computer use and bash calls stay synchronous**

The memory, text editor, computer use and bash tools are examples of Anthropic-schema client tools in the Claude API. None of their calls can be async, so an application can't answer one with a running result (`"status": "running"`) and send the outcome afterward as a late result. The exclusion covers every Anthropic-schema client tool, not only these four. When an agent pushes slow commands through one of them, bash being the typical case, the fix is to give the agent a custom tool for those commands, since custom tool calls can be async.